The liabilities part of the initiating-coverage skill's balance sheet template has two groups. Current liabilities are Accounts Payable, Accrued expenses, Deferred revenue, Current debt and Other current liabilities, with their own total. Non-current liabilities are Long-term debt, Deferred taxes and Other non-current, also subtotaled. TOTAL LIABILITIES follows both groups. The template belongs to Step 6 of Task 2 (Financial Modeling) in the skill, which ships in the equity-research plugin of Anthropic's anthropics/financial-services GitHub repository.